`response.StopDetails is { } details` is the C# property pattern used with the Anthropic C# SDK to unwrap refusal information from a Claude API response. It matches only when `StopDetails` is non-null, and it binds the object to the variable `details`. Combined with a `StopReason` comparison, it forms a single condition. Inside the block, `details.Category?.Raw()` yields the category value and `details.Explanation` yields the explanation.

```csharp
if (response.StopReason == "refusal" && response.StopDetails is { } details)
{
    Console.WriteLine($"Refused ({details.Category?.Raw()}): {details.Explanation}");
}
```